**Can I move our design systems to Claude first and sort out visibility later by flipping Organization-wide sharing on or off?**

No, the setting's state at the time of the move is what counts. If Organization-wide sharing is off while you move from standalone Claude Design (claude.ai/design) to Claude, what moves arrives shared only with its owner and the people added by name, and switching the setting on afterward doesn't share it. The reverse holds too. A design system that moved while the setting was on remains shared after you turn the setting off, until someone who manages that design system stops sharing it.